Adding a version to a Plugin, seeing which versions exist, fetching one of them and downloading its `.zip` archive are four separate jobs, and the Claude platform's beta organization Plugins API gives each job its own endpoint. In that order, the endpoints are named Create Plugin Version, List Plugin Versions, Get Plugin Version and Download Plugin Version Archive. Their routes all begin with `/v1/organizations/plugins/{plugin_id}/versions`, where `{plugin_id}` identifies the Plugin whose versions are being handled.